**Q: My stream handler waits for delta events to collect Claude's web search results, and it never gets the titles or URLs. What's wrong?**

You're listening to the wrong event. In a streamed Messages API response, the delta carries the search query. It arrives as a `content_block_delta` with the index of the `server_tool_use` block:

```sse
event: content_block_delta
data: {"type": "content_block_delta", "index": 1, "delta": {"type": "input_json_delta", "partial_json": "{\"query\":\"latest quantum computing breakthroughs 2025\"}"}}
```

The results come inside the `content_block_start` event of the `web_search_tool_result` block:

```sse
event: content_block_start
data: {"type": "content_block_start", "index": 2, "content_block": {"type": "web_search_tool_result", "tool_use_id": "srvtoolu_xyz789", "content": [{"type": "web_search_result", "title": "Quantum Computing Breakthroughs in 2025", "url": "https://example.com"}]}}
```

Read titles and URLs from `content` in that start event. Its `tool_use_id` matches the `id` of the `server_tool_use` block that made the call.